# Design note: a product catalog agent on Claude's Messages API

**Goal.** A retailer wants an agent that looks at a product photo, checks outside information and returns a catalog record. The team writes its own agent loop, which is a use that suits the Messages API. That API is available on every Claude model, and it is eligible for HIPAA readiness and for zero data retention, where restrictions apply to Covered Models.

**Photo input.** Claude reads images alongside text, so each photo goes into a `user` message's `content` array as a block with `"type": "image"` and a `source` object.

**Inventory lookup.** The stock system has an API. Tool use fits here, because it lets the team hand Claude tools that call external services and APIs within the Messages API.

**Supplier pages.** Some specifications appear only on supplier websites. The browser use tool covers this step: in a browser run by the team, Claude can navigate, read and interact with the pages. The computer use tool was considered, but it controls desktop computer environments, and this workflow has no desktop step.

**Record format.** The catalog database expects JSON of a fixed shape. Structured outputs supply JSON that is validated against a schema and guaranteed to follow it.

**Token budget.** One product can take many steps, so the team wants a budget that spans the entire agentic loop. Task budgets provide that through `output_config.task_budget`. The design treats the figure as advisory, which is how the feature is defined.

**Open item.** The team still has to confirm that its chosen model supports each added feature.